**`private, no-store` on transparency log checkpoints**

`Cache-Control: private, no-store` is the header on checkpoints of the Access Transparency transparency log (beta, Compliance API), and it also appears on proofs, keys, partial tiles and errors. For checkpoints the rule is absolute: never cache one. Each checkpoint states the log's tree size at signing time, so a stale copy conceals how large the log is now. Access Transparency events served since then would seem not to be covered by the log.